**Reacting to mail with one loop**

Ben, an office manager who scripts in Python, wants an agent to process each email from one company's domain as it arrives. His current script sleeps, wakes and compares inbox listings.

The MCP Events extension (SEP-3415, Final, created 2026-10-05) lets a client subscribe to an event type that a server offers. Its non-normative appendix shows an example Python client SDK:

```python
sub = await client.subscribe(
    name="email.received",
    arguments={"from": "*@anthropic.com", "redact_pii": True},
)

async for event in sub:
    details = await client.call_tool("get_email", {"id": event.data["messageId"]})

await sub.cancel()
```

`client.subscribe` takes the event name and the arguments, whose meaning the server author defines. The `async for` loop yields events whether they were delivered by poll, push or webhook, so Ben writes it only once. Calling `await sub.cancel()` unsubscribes when he is finished.